A purchasing manager at a machine shop has released a bid package for a finishing job. She has several suppliers to contact and worries that an AI assistant might email them or pick a winner without her.

The `supplier-quote-request` skill in Anthropic's Claude for Manufacturing plugin handles this stage in its supplier loop, steps 8 to 10, described in `reference/supplier-loop.md`. The loop covers what happens between a released request-for-quote (RFQ) package and the incoming bids: who gets asked, what each supplier is sent, and who has not answered.

The division of work is fixed: "The buyer sends every email and makes every decision." The skill is written to draft, track and compare. It never sends, never awards, and never decides that a supplier who went quiet has dropped out. If one of her platers stops replying, whether that plater is still in the running remains her decision.